# The same 401 returns after signing in to Claude Code again

An inactive account or organization is the explanation when a new sign-in with the same account brings back the same 401 in Claude Code. A single `/login` is the test, provided `/status` shows nothing but a login: it would have replaced a credential that was merely revoked. Look at which account and organization `/status` names, then ask that organization's admin to restore access. This sequence applies to the error `401 Invalid authentication credentials`.